**Q: How do I keep from handling the same Zoom event twice when a webhook gets retried?**

The Zoom plugin's webhook example in anthropics/knowledge-work-plugins gives every event a unique ID made of the event name, the `event_ts` value and the payload object's `id` (an empty string when there is none). Processed IDs are held in an in-memory `Set` named `processedEvents`. When an ID is already in the set, the handler logs the duplicate and skips processing, but it still answers with status 200.

```javascript
const processedEvents = new Set();

app.post('/webhook', (req, res) => {
  const { event, event_ts, payload } = req.body;

  const eventId = `${event}-${event_ts}-${payload.object?.id || ''}`;

  if (processedEvents.has(eventId)) {
    console.log(`Duplicate event: ${eventId}`);
    return res.status(200).send();  // Still return 200
  }

  processedEvents.add(eventId);
  handleEvent(event, payload);
  res.status(200).send();
});
```